**Why do computer use clicks land way off on my MacBook?**

*Hi all! I'm trying Claude's computer use tool on a Mac, and the clicks end up about twice as far right and down as they should. Did I break something?*

The likely cause is the Retina display. On macOS, Retina screens are captured at a device pixel ratio of 2, meaning that the screenshot has double the resolution of the logical coordinates the screen uses. The computer use tool's coordinates refer to the screenshot you returned, so applying them directly overshoots.

Pick one of two fixes. Downscale the screenshot by 2x before sending it to the Claude API, or keep it as captured and halve the returned coordinates before clicking, so that (800, 600) becomes (400, 300).